A chat assistant built on the Claude API reads a response and then assembles the next turn. If a request was refused along the way and a different model took it over on the server side, both steps deserve a check. What does the response contain now, streamed or not streamed? What should go back in the next request? Anthropic answers these two questions in its reference on server-side fallback responses.